Airtree, a venture capital firm, reported three time savings for its investment team from Claude Cowork. Market and competitor research that would have taken two days was done in minutes. Board meeting summaries that took 30 minutes to write were finished in two minutes. Pre-meeting research that took an hour a day also came down to minutes. Partner Jackie Vullinghs gave these figures in a Q&A with Anthropic.